Until the Claude Enterprise parent turns on the Compliance API, a linked Claude Console organization with Enterprise Frontier Safeguards can read a short list of things, and only using a credential restricted to itself. Flagged messages come from `GET /v1/compliance/review/items/{item_id}`. Safety Cases and Safety Notices are served under `/v1/compliance/review/cases` and `/v1/compliance/review/notices`. The Transparency log sits under `/v1/compliance/transparency_log/`. Activity, with Access Transparency events, comes from the Activity Feed at `GET /v1/compliance/activities`. All remaining Compliance API endpoints return an error.